The cold-start-interview skill of the commercial-legal plugin (anthropics/claude-for-legal) explains to non-lawyers why the plugin treats them differently, and says the explanation "isn't a disclaimer." In its account, the plugin is good at research, organization and structure, whereas licensed legal judgment about a user's specific situation is something a tool can't give. The skill adds that a few hours of a lawyer's time at the right moment is usually cheaper than the mistake.